`issuer`, in the `agent_identity` settings of self-hosted Claude Managed Agents, is the URL from which MCP servers and gateways fetch the public keys that verify agent tokens. It must use `https://`, have no path or trailing slash, and sit on a hostname that you can keep.

```yaml
agent_identity:
  issuer: https://agents.example.com
```

Don't point it at the Managed Agents server's own address, because that server doesn't serve the keys at the paths receivers request. A static web host works.